**Naming the workspace in an AWS List Events request**

The URL for a Claude Managed Agents session's events on Claude Platform on AWS, `https://aws-external-anthropic.$AWS_REGION.api.aws/v1/sessions/$SESSION_ID/events`, contains a region and a session ID but no workspace. The workspace ID travels in a header instead, unlike on Google Cloud (Anthropic managed), where it is part of the path. For this beta List Events request, the value of `$ANTHROPIC_AWS_WORKSPACE_ID` is passed as `anthropic-workspace-id: $ANTHROPIC_AWS_WORKSPACE_ID`.